A low grade on an eval case says that a Claude app's output fell short, without saying what happened during the run. The model may have declined the request, or it may have run into its `max_tokens` output limit. An eval runner can note each of those events for every case, separately from the quality grade. Whether the model refused and whether it hit `max_tokens` both belong to the per-case measurements called side-channel metrics.